`CodeExecutionTool20260120` is the code execution tool type used for programmatic tool calling in the Claude C# SDK. Two further types are key to the feature: `ToolResultBlockParam` and `ContentBlockParam`. Programmatic tool calling is non-beta, so requests go through `client.Messages.*` with the request types from `Anthropic.Models.Messages`, and the `client.Beta.Messages.*` path is not needed.